# Exercises: diagnose the mistaken assumption

Each scenario takes place on Claude Models on Google Cloud (Anthropic managed), which Anthropic operates. Find the error before reading the solution.

**Exercise 1.** A computer use agent ran Claude Mythos 5.2 with `computer_20251124` on Amazon Bedrock. The same request is rejected after the move, and the developer suspects a platform outage.

*Solution.* Claude Mythos 5.2 and Claude Fable 5.2 reject that tool version on every platform other than Amazon Bedrock. Bedrock was the exception, and the rejection here is expected.

**Exercise 2.** A custom worker for a self-hosted sandbox (beta) is configured with an environment key, and its sessions are meant to use a memory store.

*Solution.* Both choices are wrong. The worker signs in with Google Cloud credentials, and memory stores are not available to its sessions.

**Exercise 3.** A Ruby service on SDK 2.2 raises `NotImplementedError` on a user profile call. A Go service on 2.2 finds only `client.Beta.UserProfiles`. The team concludes that user profiles are unsupported.

*Solution.* Create, retrieve, list and update are supported; delete is not listed. Ruby and Go both show these symptoms before version 2.3.0. Upgrade to the latest client or call the organization-level base URL.

**Exercise 4.** A launch plan marks thinking block-binding controls and OpenTelemetry tracing of API spans (destinations) as available.

*Solution.* Block-binding controls are unconfirmed here, not verified either way, so they need a test unless their documentation page names the platform. Span tracing counts as available only if the API tracing page names it.